**claude.ai/code suddenly says "Can't reach" while a subagent was halfway through a refactor. So my work has stopped, right?**

Not necessarily. At claude.ai/code or in the Desktop app, a **Can't reach** message, like **Remote Control disconnected**, only means your browser or app lost contact with Claude Code on your computer. Remote Control sessions run locally, with the web view acting as a window into them, and neither message reveals whether Claude or the subagent you were watching is still at work. To find out, look at that computer and see which state Claude Code is in: showing a disconnect line, running with no failure, or not running. Each state has its own way to reconnect.